A landscaping firm's proposal generator leaned on two habits under hosted Claude Managed Agents: it declared up front what a finished proposal looks like, and it waited for a callback to learn how the work was going. After the move to a self-hosted Claude Managed Agents server, the first step errors out and the callback never comes.

The declaration is a session outcome, and defining one on a self-hosted server returns a `400` error. The developer should describe the task, including what the proposal must contain, in a `user.message` event instead. The callback is a webhook notification, and a self-hosted server sends no webhooks. To replace them, the app follows each session on the event stream, and its workers poll for work.